# How to remove Claude Managed Agents sandboxes from a Kubernetes cluster

A `cma-sandboxes` Helm release, which runs Claude Managed Agents self-hosted sandboxes with one gVisor pod per session, has to come out in a fixed order. The chart's network policies confine each running sandbox, so they must outlive the last one. The session sandboxes that the dispatcher created, and their volumes, sit outside the Helm release. A bare `helm uninstall` therefore strips the policies and leaves those sandboxes running with access to the metadata server, the cluster's API endpoint and the private ranges.

```sh
# 1. Stop the dispatcher, so it makes no new sandboxes:
kubectl -n cma scale deployment cma-dispatcher --replicas=0
# 2. Delete the warm pool and every sandbox claim, and on gke every sandbox:
kubectl -n cma delete sandboxwarmpool cma-sandbox
kubectl -n cma delete sandboxclaims --all
kubectl -n cma delete sandboxes --all          # gke only
#    Wait for the garbage collection: repeat this until it finds nothing.
kubectl -n cma get sandboxes,pods,pvc
# 3. Uninstall the release, which takes the network policies:
helm uninstall cma --namespace cma
# 4. Delete the namespace:
kubectl delete namespace cma
```

Step 2 is finished when the check prints `No resources found in cma namespace.` A claim that remains holds on to its volume, and a storage class set to `Retain` keeps the backing disk.

In step 3 Helm passes over the warm pool, which is already gone. It removes the dispatcher, the network policies and the chart's objects outside the namespace. One of those is the cluster-wide binding through which the dispatcher asks the cluster who a sandbox's token belongs to. On `eks` the other is the RuntimeClass, when this release created it, so that release is the last one to remove.

Revoke the environment key if the environment is not moving elsewhere.